`/cost` is a Claude Code command that serves as an alias for `/usage`. An alias is a second name for the same command, so typing `/cost` in a session runs `/usage` and has no separate behavior of its own. Like every Claude Code command, it is recognized only at the start of a message.

```
/cost
```